A recipe assistant sends easy questions to a cheaper Claude model and harder meal plans to another, all within one chat. Each model has always had its own prompt and tool list. The developer wants reasoning carried between turns without breaking chats in progress.

For running conversations, the developer keeps each model's last version of `system` and `tools`. A gap remains. With preserved thinking, the Claude API first asks whether the current model reads `thinking` blocks from the model that produced them. If so, it runs the prefix check, which tests whether the conversation before the block is unchanged. Where one model runs that check on the other's blocks, per-model `system` or `tools` still fail it.

The remedy is to set `prefix_mismatch_behavior` to `"drop_block"` on the requests of the model doing the checking. That setting needs `adaptive` thinking.